# Troubleshooting: a connector's skill is missing or won't load in Claude Code

**Setup:** a Team or Enterprise member signs in to Claude Code with `/login` and uses a claude.ai connector whose MCP server provides skills.

**No connector offers any skills.** Check the organization's settings. An Owner needs **Skills over MCP** on in **Organization settings > Connectors**, and **Plugins and skills** has to be on as well. In an Enterprise organization with custom roles, the member's role also needs the **Skills over MCP** permission in **Organization settings > Roles**. Enable these only for servers you trust, since skill instructions or code can make Claude take unintended actions, including through prompt injection.

**One connector loads nothing, or asks every time.** Look at that connector's **Default restriction for unconfigured tools**. **Restrict to Blocked** prevents any skill from loading, typed commands included. **Restrict to Always ask** requires approval on each load. Adjusting per-tool controls won't help, because they don't apply to skills.

**Part of a large catalog is absent.** A server shows at most 100 skills.

**One skill fails.** Anthropic scans skills from some connectors, such as third-party Directory connectors added on claude.ai. For a scanned skill, ask the provider to check:

- The limits of 16 MiB and 512 files per skill.
- A `.zip` archive or a system file such as `.DS_Store`, either of which keeps the skill from loading.
- Compiled code, minified code, or an archive the scan can't open, any of which can fail the scan.

The scan can skip images (PNG, JPEG, GIF, BMP, ICO, SVG), PDF, fonts (WOFF, WOFF2, TTF, EOT), audio and video (MP3, MP4, WAV, AVI, MOV), and common dependency lock files.